An agent in a Claude Managed Agents (beta) session may seem slow or expensive, and the Claude Console's session viewer has figures for both concerns. Median duration, failures, and call counts for each configured tool appear on the Inspector's Tools tab, where choosing a tool shows its calls and lets you jump to one in the transcript. Status, context size, and cost for every thread appear on the Threads tab, where choosing a thread opens details including its agent, model, context usage, and cost.